**Which tool does the commerce-agents merchant agent use to change a campaign, and how does it identify an existing one?**

The tool is `stage_campaign`. The marketing-campaigns skill in anthropics/commerce-agents tells Claude to use it for three kinds of change: a draft, a copy change and a budget move. Staging holds the change until a person approves it. When the change concerns a campaign that already exists, the id must be one that `get_campaign_performance` returned. That is the same tool the skill uses for a campaign's spend, revenue, return and status.